**Add to workspace** is the Claude Console action that gives a service account a place in a Claude Platform workspace. It appears on the Service accounts page (`platform.claude.com/keys/service-accounts`), in the account's menu or on the account's own page. You must be an organization admin to use it, or an organization developer who is a Workspace Admin in that workspace. Filtering the list by workspace shows which accounts a workspace contains.